A spreadsheet-analysis agent runs a formula tool, and its history mixes questions, tool calls and tool results. The developer divides this history at a fixed message count before summarizing the first part. Now and then the division lands just after Claude asked for a calculation, and the request fails.

Keep-tail compaction on Claude Platform (beta, header `compact-2026-09-04`) summarizes the messages before a developer-chosen cut and keeps the rest verbatim. The cut has a rule for tool use: no tool call may be left open, so each call and its result belong on the same side. When the messages sent for compaction end in an `assistant` turn whose tool call has no result yet, the Claude API rejects the compaction request.

The agent should move its cut earlier, so that call and result are both kept, or later, so that both are summarized.